Overnight, Hamid's research agents run under spending limits, and some mornings he finds one stopped halfway through a report with nobody alerted. He wants a process that hears about it and decides what to do. For sessions that run with a budget, Claude Managed Agents offers the `session.budget_reached` webhook. It fires once, when a session's list cost reaches its cap, and the session pauses with its work intact. The event carries the session id, so a supervisor process can choose per session between raising the budget to let the work continue and leaving it paused. Inside a Python webhook handler:

```python
event = json.loads(body)
session_id = event["resource_id"]
if event["event_type"] == "session.budget_reached":
    review_budget(session_id)
```

`review_budget` is Hamid's own function, which might page an operator. When it raises a cap, the budget's amount is in cents, so "500" is $5. The webhook is registered in the Console under Settings → Webhooks.